Some users of a garden-design service have their soil test results ready at the start. Others receive them from the lab days into the conversation with the planning agent. The developer's stopgap for latecomers is to discard the conversation and begin a fresh one.

That restart is unnecessary. The Ruby SDK for Claude Managed Agents can attach an uploaded file to a session (one run of an agent) at two moments. When the file is available up front, it goes in the `resources:` array at creation. When it arrives later, `client.beta.sessions.resources.add` attaches it to the session that is already open.

```ruby
require "pathname"

file = client.beta.files.upload(file: Pathname("data.csv"))

# Results available at the start
session = client.beta.sessions.create(
  agent: agent.id,
  environment_id: environment.id,
  async_tools: {type: "enabled"},
  resources: [{type: "file", file_id: file.id, mount_path: "/data.csv"}]
)

# Or: results arrive once a session is open
resource = client.beta.sessions.resources.add(
  session.id,
  type: "file",
  file_id: file.id
)
```

Either route refers to the upload by `file.id`.